While prototyping a document summarizer in Jupyter, data analyst Priya finds that her asynchronous LlamaIndex queries to Claude complain about a loop that is already running. She wonders whether the fix also belongs in the plain Python script she plans to write later.

The cause is Jupyter itself. It runs an event loop behind the scenes, and starting another event loop for async queries produces nested event loops, which are normally not allowed. The Claude Cookbook notebook "RouterQuery engine" (March 1, 2024), which uses LlamaIndex with Claude Opus 5.5 in Python, permits the nesting for convenience with `nest_asyncio`:

```python
import nest_asyncio
nest_asyncio.apply()
```

These two lines are necessary only in a Jupyter notebook. Priya runs them near the top of her notebook, before any queries, and leaves them out of the standalone script.